Home buyers using a mortgage-quote chatbot often ask something new while a lender rate check is still going, and they need an answer before it ends. The app uses async tools on the Claude Messages API: the slow call got a `tool_result` with `status: "running"`, and the app is holding Claude's `wait` call unanswered.

When the buyer writes, stop holding. Answer the wait call and put the buyer's text last in the same `user` message, after any late results. If a call stays running, Anthropic recommends appending a space and a fixed text to the answer's `content`:

```json
{
  "type": "tool_result",
  "tool_use_id": "toolu_02",
  "content": "No news. The wait ended after 35 seconds. If a message from the user follows that you have not answered and it needs a tool call, make that call now. Otherwise write your reply in a response with no call, even if you can only say that the work is still running. Do not call wait in that response."
}
```